Seeing the same person under two products on a single date is possible in Claude Enterprise analytics. Voice mode, among other activity, can still land under chat or Cowork while the rest of that person's day is reported under a different product. A split can also occur on the first day of use and on the day access is turned off, with no guaranteed division. The product involved is Chat and Cowork unified (claude.ai chat with Cowork's features), as reported by the Claude Enterprise Analytics API.